**`override` on a Claude Approvals rule**

An `override` entry in `.claude/approvals.yml` changes its rule's verdict while the override's own `if` condition, which is required, is true. Claude Approvals reads the list from the top, and the first true override applies. Each entry needs at least one of `verdict`, `reuse`, or `findings`. Each field written in `verdict` replaces the rule's field, and `seats` is replaced as a whole. `reuse` and `findings` replace the rule's whole value. `purpose` and `use` are optional, and here `use` can copy `verdict` and `findings`.

```yaml
override:
  - { if: "claude/code_review = pass", verdict: { claude: approves, seats: 1 } }
```